Each night, a grant-finding tool for community theaters submits its web research to Claude as one bulk job. A few items return unfinished, and the developer's script saves only their partial content for resubmission, discarding everything else.

Those items ended with `stop_reason: "pause_turn"`, which a batch request returns when the server-side loop that runs tools such as web search hits its per-turn iteration limit. The way to continue depends on one setting. This tool's Message Batches requests enable Resumable Messages, a beta feature of Claude Platform. In that case the paused result is continued in a later batch, and the new request must carry two things: the paused content and the result's resumption token.

The script should store the token with the content for every paused item and send both in the next night's batch. Without Resumable Messages, a follow-up request with the returned content continues the turn.